Four settings problems can stop a Claude Code plugin uninstall. The plugin's `enabledPlugins` entry may survive a write that reported no error. Saving the file may fail, with the error given in parentheses. The file may exist but be unreadable as settings, as with invalid JSON, so it might still enable the plugin. Finally, a project or local settings file may go unread because it or its `.claude` folder is a link leading to a network location, or because its path couldn't be checked. The cause and the file both appear after `"<plugin>" was not uninstalled:`.